150,000 tokens is the threshold that applies in the Claude beta Messages API when compaction, the server-side summarizing of a context being closed, has not been configured otherwise. The number acts as a lower bound on the closed context, since the final iteration's output and tool results can push the context beyond it. This guarantee depends on an input-token trigger, the default kind, being in effect. Under that condition, each `compaction` entry in `usage.iterations` marks a context that had grown to the threshold or more.